# Annotated Script: Flagging Retired Claude Model IDs in Python

In Claude Console, the Usage page (platform.claude.com/spending/api-usage) has an **Export** button that downloads a CSV of API usage split by API key and model. That file tells a team which Claude models its keys have been calling, so updates can be ordered before a retirement date arrives. The plain Python helper below takes model IDs copied from the export and reports the ones already retired on Anthropic-operated platforms.

```python
# model ID: (deprecated, retired) on Anthropic-operated platforms
RETIRED = {
    "claude-3-7-sonnet-20250219": ("2025-10-28", "2026-02-19"),
    "claude-3-5-haiku-20241022": ("2025-12-19", "2026-02-19"),
    "claude-3-haiku-20240307": ("2026-02-19", "2026-04-20"),
    "claude-opus-4-20250514": ("2026-04-14", "2026-06-15"),
    "claude-sonnet-4-20250514": ("2026-04-14", "2026-06-15"),
    "claude-opus-4-1-20250805": ("2026-06-05", "2026-08-05"),
    "claude-sonnet-4-5-20250929": ("2026-09-30", "2026-11-30"),
}

def report(model_ids):
    for model in sorted(set(model_ids)):
        if model in RETIRED:
            deprecated, retired = RETIRED[model]
            print(f"{model}: deprecated {deprecated}, retired {retired}")
```

**Why a match matters.** A retired model is no longer available for use. Any code path that still sends one of these IDs to the Messages API on the Claude API gets a 404 `not_found_error` back.

**Two pairs share a day.** Claude Opus 4 and Claude Sonnet 4 were both retired on June 15, 2026. `claude-3-7-sonnet-20250219` and `claude-3-5-haiku-20241022` were both retired on February 19, 2026, which was also the day `claude-3-haiku-20240307` was deprecated.

**Scope of the dictionary.** These dates describe Anthropic-operated platforms only. Amazon Bedrock and Claude Models on Google Cloud (Google managed) are run by partners and follow schedules of their own.

**What the script leaves out.** It lists retired models only. Deprecated models still answer requests, and finding them in the same CSV before their retirement date is the main use of the audit.